An engineer at a large manufacturer hears that a friend's startup has a page listing the tools coworkers built with Claude. He looks for it in his own workspace and finds nothing.

The page is Explore, and its default depends on the plan. It's on by default for Team. On Enterprise it's off until an owner turns it on. Users on either plan find their company's page by selecting Explore in the sidebar. If the engineer doesn't see it, he should ask an owner to turn it on in organization settings.

One category of organization was excluded at launch. When Anthropic announced Explore on December 9, 2026, it wasn't yet available to HIPAA-ready organizations. Explore was released in beta on web and desktop, so those are the places for him to look.